**Choosing the right container log for your question**

Questions about a Claude Enterprise MCP tunnel on Kubernetes map to different logs. For whether Anthropic accepted the connect token, read the `tunnel-client` container. For whether requests to your MCP servers completed, read the `mcp-proxy` container. Both run in the gateway pods, which one label selects: `app.kubernetes.io/component=gateway`.

```bash
kubectl -n mcp-tunnel logs -l app.kubernetes.io/component=gateway -c tunnel-client --prefix --tail=-1 |
  grep -E "relay authenticated|at capacity"
kubectl -n mcp-tunnel logs -l app.kubernetes.io/component=gateway \
  -c mcp-proxy --prefix --tail=-1 --since=2m | grep "request completed"
```